**Q: Did the people behind Medgate's project compare other AI coding tools before settling on Claude Code, and what stood out to them?**

They did compare tools. Marc Lecoultre is the Chief Technology Officer of OWT, the Swiss consultancy that ran the Claude Code pilot with the telemedicine provider Medgate. In Anthropic's case study he said: "We evaluated multiple AI coding solutions, but Claude Code's ability to understand complex healthcare domain logic while maintaining code quality standards was exceptional." His assessment names two things together: handling complex healthcare domain logic and keeping to code quality standards while doing so. The judgment is Lecoultre's own, given as the CTO of Medgate's consulting partner.